Marisol, a wedding florist, asked Claude for a Home Screen tile that shows the day's deliveries from an app she had connected to Claude. She stopped opening the Claude app during her busy season, and now the tile says "Update in Claude."

Her tile is a custom widget made in a chat with Claude for iOS (in beta on the Pro, Max, and Ultra plans). After about seven days without the Claude app being opened, a widget can stop getting new content. The habit that prevents this is opening the app at least once a week. The rule covers widgets that use a connected app, Claude, or location, and widgets fed by a scheduled task or a chat. Location reading stops after seven days. A scheduled task is different, because it may keep running until Marisol deletes it.